The `k12-lesson-plan-creation` skill from Anthropic makes loading the subject reference file, such as `references/math.md`, mandatory. In the skill's words, "Drafting a lesson without first reading the subject reference is a critical failure." The file holds the complete subject-specific instructions: clarify priorities, curriculum branching, grade-band structures, section structure, non-negotiables and what goes on each page.